`data.session_id` is the field that a Claude Managed Agents webhook handler uses to fetch the session that a notification concerns. It follows a general rule for these webhooks: look up the affected resource by the ID field named for that resource. The generic `data.id` is deprecated, even though a session payload such as `session.status_idled` still shows it with the same value. In Python, where `event` is the parsed result of the beta method `client.beta.webhooks.unwrap()`:

```python
data = event.data
session = client.beta.sessions.retrieve(data.session_id)
```